# Decision guide: hand the connector to an owner, or deny the request?

The Admin API endpoint `POST /v1/organizations/connector_requests/{directory_connector_id}/approve` approves a Connector Request, the combined requests of members for one directory connector. It belongs to the beta Connectors API (header `anthropic-beta: ce-connectors-2026-09-16`), which is limited to Claude Enterprise organizations. It is unavailable to Claude Platform (Claude Console) organizations and to those with HIPAA readiness enabled.

While the organization has no Connector for the listing, some connectors cannot be enabled through this API. Four such refusals share HTTP status 400, so the status alone does not tell you what to do. Read `error.details.error_code` in the response body. The endpoint can also return the general HTTP errors.

| Error code | Cause | Next step |
|---|---|---|
| `connector_requires_setup` | Enabling needs input that only claude.ai's settings can take | An owner enables it in claude.ai |
| `connector_previously_removed` | The organization enabled it earlier, then removed it | An owner enables it again in claude.ai |
| `legal_attestation_required` | Legal terms must be accepted at each enablement, which only a signed-in owner can do | An owner enables it in claude.ai |
| `connector_unavailable` | It cannot be enabled through the API or in claude.ai | Deny the request |

**Choose the owner** for the first three codes. When an owner enables the connector in claude.ai, that action approves the Connector Request. For `connector_requires_setup`, `details.setup` names the input that is needed.

**Choose denial** for `connector_unavailable`. An owner cannot help here, because claude.ai cannot enable the connector either. The connector directory may no longer list it, for example, or may not offer it to the organization. Denying the Connector Request gives the waiting members an answer.